**A few batch results stopped with `pause_turn`. Did they fail?** I'm enriching thousands of dataset rows using web search through Message Batches.

They're paused, not failed. Every Claude server tool supports batch processing, and in a batch the server-side agentic loop works as it does for synchronous requests, with a higher per-turn iteration limit. When the loop hits that limit, the response ends with `stop_reason: "pause_turn"`. Continue by submitting a follow-up request that includes the returned content. If the request enabled Resumable Messages (beta), continue in a later batch and send the result's resumption token along with the paused content.

Enriching a dataset with web information is a common batch workload, as are checking many documents against current sources and running analysis code over many files.